A developer at a music-lesson marketplace uses one personal key for a practice-plan generator in two workspaces. Calls to Claude succeed in the first. In the second, where this person was added only to handle billing, each call is refused, although the workspace ID is correct.

A personal Developer API key acts as its owner, with the owner's roles. When the owner's role in the named workspace doesn't allow the request, the Claude API returns a 403 `permission_error` with a message such as:

```
The account linked to this API key does not have permission for this endpoint.
```

The Workspace User and Workspace Billing roles are examples: neither can send Messages requests. Editing the `anthropic-workspace-id` header's format won't help, as the role is the obstacle. The key's owner needs a role in that workspace that allows API use, or the workload needs a key whose owner has one.